Members of an investing club vote on a stock each month through their app, and this month's pick is Costco. The club keeps one written standard for its discounted cash flow (DCF) spreadsheets, and the developer wants the agent held to it without repasting the text.

An outcome in Claude Managed Agents (beta) fits: the agent builds the file while a separate grader scores it against a rubric. The standard, written as Markdown criteria, is uploaded once with `client.files.upload(...)`. In the Python below, `rubric` is that upload and `session` is an existing session.

```python
client.beta.sessions.events.send(
    session_id=session.id,
    events=[{
        "type": "user.define_outcome",
        "description": "Build a DCF model for Costco in .xlsx",
        "rubric": {"type": "file", "file_id": rubric.id},
        "max_iterations": 5,
    }],
)
```

Setting `max_iterations` to 5 raises the default of 3. Work begins on receipt with no `user.message`, and next month's session can reuse the same `file_id`.